Samuel runs his speech synthesizer at a slow, comfortable rate. When he starts Claude Code with plain-text output on, the opening confirmation is still being spoken as the prompt arrives, and he would like a longer gap. His friend Beth, who listens at high speed, would like a shorter one.

Both adjust the same thing. In screen reader mode, Claude Code prints a confirmation line such as `[Screen Reader Mode: on via env]` and then waits 3 seconds before it draws the prompt, so the screen reader can finish the line. The `CLAUDE_AX_STARTUP_QUIET_MS` environment variable sets how long that wait lasts. Samuel raises it and Beth lowers it.

The variable requires Claude Code v2.1.217 or later and concerns screen reader mode only. Pressing any key also ends the wait.